Setting a task budget on a Claude API request from C# requires the beta side of the Anthropic SDK: the call goes to `client.Beta.Messages.*`, since the feature is in beta. The budget sits inside the beta output configuration type, `BetaOutputConfig`. Within that object the assignment reads `TaskBudget = new BetaTokenTaskBudget { ... }`, with the budget's fields filled in between the braces.